**We run a Managed Agents job overnight with nobody watching. How should our TypeScript client handle tool calls that ask for permission?**

Watch the stream for tool-use events marked `evaluated_permission === 'ask'` and answer each with `user.tool_confirmation`. The decision comes from `approve()`, a function you write yourself: it can ask a person or apply your own rule. When the run is unattended, it should deny.

```ts
for await (const event of stream) {
  if (
    (event.type === 'agent.tool_use' || event.type === 'agent.mcp_tool_use' || event.type === 'agent.custom_tool_use') &&
    event.evaluated_permission === 'ask'
  ) {
    await client.beta.sessions.events.send(session.id, {
      events: [{
        type: 'user.tool_confirmation',
        tool_use_id: event.id,
        result: (await approve(event)) ? 'allow' : 'deny',
      }],
    })
  }
}
```

Check all three Claude Managed Agents event types, because MCP tools and custom tools can ask too.